**Q: We already run Claude inside an agent framework where it can execute code. A teammate wants to port the Claude Cookbook zoom tool into it so Claude can read dense diagrams. Is that work actually necessary?**

Possibly not. The Claude Cookbook zoom-tool recipe itself notes that if Claude runs in an agent framework with code execution, you may not need to build the tool. An agent that can run code will typically write its own crop-and-magnify script on demand. That is the same pattern, self-served: cut out the region that is too small to read and look at it enlarged.

"Typically" is not a guarantee, so check how your agent handles a few detail-heavy images before dropping the idea. The custom tool, which takes absolute pixel coordinates and returns a magnified crop of the full-resolution original, supplies this ability when Claude has no code execution available.